`autoUpdaterEnforcementHours` and `installedUpdateEnforcementHours` time Claude Desktop's restarts for updates, and v5.11492.0 (2026-11-12) changed how they interact with the macOS keychain in third-party (3P) deployments. With no number set, the restart waits while the keychain is locked, for up to 72 hours, so that a saved provider API key still opens afterwards. With a number set, a locked keychain doesn't delay the restart.